An architecture firm that runs on AWS will host storage for a building-spec review tool. Its cloud engineer writes to the tool's developer: "We'll just use our usual region. What else do you want from us?"

For a customer-held Amazon S3 bucket with Enterprise Frontier Safeguards (EFS) on Claude Platform, the developer should slow the region decision down. Two things go to the firm before it picks: the list of supported AWS regions, and the check for an AWS organization policy that blocks Anthropic.

Once the firm has reviewed both, it sends back three details:

- a new bucket name
- the bucket's region
- the firm's AWS account ID

In an Admin API registration, these fill `bucket_name`, `region` and `account_id` in the `aws` `provider_config`. The developer also sets the firm's `user_profile_id` in that request, because it can't be added later.